A front-end team lead is writing a script that approves Claude Code's request to run the linter and swaps in the project's standard command. He has an older script that changes a tool's arguments and is about to copy its JSON layout.

The layouts differ by event. His new script is a `PermissionRequest` hook, a handler that answers a Claude Code permission request on the user's behalf. It nests both `behavior` and `updatedInput` inside a `decision` object:

```json
{
  "hookSpecificOutput": {
    "hookEventName": "PermissionRequest",
    "decision": {
      "behavior": "allow",
      "updatedInput": {
        "command": "npm run lint"
      }
    }
  }
}
```

Here `"behavior": "allow"` grants the request, and `updatedInput` rewrites the command to `npm run lint`. A `PreToolUse` hook, by contrast, puts `updatedInput` directly under `hookSpecificOutput` and gives its verdict in `permissionDecision`.